Tomás wrote a plugin that helps his operations team ship releases, and he calls it "Deployment Tools." He wants colleagues on the company's Claude Team plan to see that friendly title when they browse the organization's plugin catalog.

Claude separates the plugin's name from its label. The name of a plugin in an organization marketplace must be lowercase words joined by hyphens, with a maximum of 64 characters. `deployment-tools` is valid, while `Deployment Tools` is not. This name, also called the slug, is the plugin's unique identifier.

For the readable label, Tomás as the plugin's author sets a `displayName`. The catalog then shows that text in place of the slug. Without a `displayName`, his colleagues would see `deployment-tools` in the listing.